**Practice problems: matching a Claude Platform lever to a situation**

All measured figures in the answers are Anthropic-internal and directional, so confirm them on your own workload.

**1.** A coding agent's attempts on the Claude API often end with `stop_reason: max_tokens`. A teammate fears that a higher cap will inflate cost. What do you change?

*Answer:* Raise `max_tokens` to 64,000. Cost per solved task did not rise in testing, and just 7 of about 18,000 turns were longer than that.

**2.** Every output passes through an automated verifier, and all requests run at `high` effort. How can you spend less?

*Answer:* Start each task at `low` effort and send only the failures back at `high`. The pass rate was the same, at about 40% lower cost.

**3.** Users complain that agent runs take too long, and a slightly lower score is acceptable.

*Answer:* Tell the model that time matters and show it the elapsed time. Runs took 7% to 47% less time and lost a few points of score.

**4.** A migration covers more material than one context window holds.

*Answer:* Use the orchestrator strategy, which splits the work and gives the parts to lower-cost models.

**5.** Claude Sonnet 5.5 handles routine steps in your agent and stalls only at hard decisions.

*Answer:* Try an advisor, a second model that yours can consult. It helps only when it is actually consulted, so first measure the consult rate and price the advisor's model alone at low effort.